**Binding a spare Claude Code process to a folder**

A process started by `prewarm()` (alpha, TypeScript Agent SDK v0.3.282 or later) has no session until you give it a working directory and a first message. The directory, `options.cwd`, is mandatory. Optional `ClaimOptions` are `model`, `permissionMode`, `maxThinkingTokens`, `additionalDirectories`, `agents`, `title`, `appendSystemPrompt`, `env` for per-session tokens, and `settings` for a flag-settings overlay. A `Query` comes back synchronously, as with `query()`. The single-use method on `SpareProcess` that performs the binding is `claim()`:

```typescript
function begin(spare: SpareProcess, prompt: string, cwd: string) {
  return spare.claim({ prompt, options: { cwd, title: "Review" } });
}
```